**Claude Fable 5 said "I'll now run the tests" and then did nothing. Is my session broken?**

*We were far into a long session. No tool call came, the turn just ended.*

This is a rare behavior called early stopping. Deep into a long session, Claude Fable 5 occasionally announces a step in text without making the matching tool call, or asks for permission although it has what it needs. Answering "continue" or "go ahead and do it end to end" is enough. To spell out when a pause is appropriate, add a checkpoint instruction to your prompt:

```text
Pause for the user only when the work genuinely requires them: a destructive or irreversible action, a real scope change, or input that only they can provide. If you hit one of these, ask and end the turn, rather than ending on a promise.
```